**Tracking down which Bundle blocks a Claude Tag credential's host**

To learn why a host is blocked for a credential, go through every Bundle that the Claude Tag API lists and read its domain entries for a block entry matching the host. An entry that only requires approval is shown as a block entry as well. The API, a beta for Claude Enterprise organizations only, leaves out Bundles managed by Claude Tag, so an empty search moves on to claude.ai and after that to the Anthropic account team. This procedure applies when a credential request returns `400` with `credential_host_restricted`.